A server certificate that you issue for a Claude Enterprise MCP tunnel needs an `AuthorityKeyIdentifier` that matches a value on the certificate authority (CA) that signed it. A CA certificate lacking that value leaves nothing to match and misses its own requirements too. The value is the CA's `SubjectKeyIdentifier`. While confirming it, look for `keyCertSign`, which your CA certificate must list in its `KeyUsage` extension.